**Q: Can my Slack bot's Managed Agents session get access to a GitHub repo?**

Yes. A GitHub repository can be mounted into a Claude Managed Agents session container by passing a `resources` entry of type `github_repository` on `sessions.create`:

```
resources: [{type: "github_repository", ...}]
```

This is one of the extensions that the Slack × Claude Managed Agents quickstart suggests once the base bridge works. In that quickstart, session-side edits go in `src/agent.ts`. The `...` stands for the remaining fields, and the quickstart's CLAUDE.md says to pull exact shapes from the `/claude-api` skill's `shared/managed-agents-*.md` docs instead of guessing names.